Claude Models on Google Cloud (Anthropic managed) organizations enable the Compliance API through the Claude Console. A user with the `roles/claude.admin` IAM role opens it from the Google Cloud console and turns on the **Compliance API** toggle on the Compliance page. No Compliance Access Key or Admin API key is created. To read the Activity Feed, append `/v1/compliance/activities` to the base URL without the workspace and send requests with Google Cloud credentials.